**Why an old key survives after it was left out of an update**

A script that drops a key from its local copy and then updates the agent will find that key still stored. In the Claude Managed Agents beta, omission preserves a key, and only an explicit `null` value (`None` in Python) removes it. Keys that the request does supply are created or overwritten. If an agent holds `team` and `owner` and the update sends only `owner`, `team` remains untouched. The field that follows these key-by-key rules is `metadata`.